To see which files belong to a particular Claude Managed Agents session, ask the beta Files API for a listing scoped to that session. The TypeScript request carries two values: the session ID, and the beta flag `managed-agents-2026-04-01`. They go into `scope_id` and `betas` respectively on `client.beta.files.list`, and the entries are read from `data` on the response.

```typescript
const files = await client.beta.files.list({
  scope_id: session.id,
  betas: ["managed-agents-2026-04-01"],
});
for (const f of files.data) {
  console.log(f.filename);
}
```